# The building blocks of Claude Managed Agents

Claude Managed Agents, a beta feature of Claude Platform that uses the beta header `managed-agents-2026-04-01`, is organized around four core concepts: the agent, the environment, the session, and events.

An **agent** is a definition made of the model, the system prompt, tools, MCP servers, and skills. It describes what will do the work. An **environment** describes where the work happens. It is the configuration for where sessions run, and it takes one of two forms: a cloud sandbox that Anthropic manages, or a self-hosted sandbox on infrastructure that you operate yourself.

A **session** brings those two together. It is a running instance of an agent inside an environment, carrying out a specific task and producing outputs. The distinction between agent and session is the distinction between a definition and a live instance: the system prompt belongs to the agent, while the task in progress belongs to the session.

**Events** are how your application and the agent communicate. User turns, tool results, and status updates are all events.

The basic workflow follows the concepts in order:

1. Create an agent.
2. Set up an environment.
3. Start a session.
4. Stream the agent's responses.

Consider a coding assistant. Its model, its instruction to write clean and well-documented code, and its tools form the agent. The Anthropic-managed cloud sandbox chosen for it is the environment. One run of that assistant on one programming task is a session, and the request that your application sends along with the status updates that it receives are events.